Project instructions in Claude Code Projects (public beta), the brief each new thread starts from, work best when they cover five things: what the project is for, where work happens (repositories, starting branch, pull request naming), how a thread checks its work before calling it done, what to do when something is missing, and what needs your go-ahead. Two sample rules:

```text
- Branch from main and open one draft pull request per thread.
- Before you call work done, run `make test` and `make lint` and paste the summary lines in your final message.
```